Watching Bash commands calls for the `bash` event, whose condition field is `command`. File edits use `file`, which exposes `file_path`, `new_text`, `old_text` and `content`. User input uses `prompt` with the field `user_prompt`. Completion checks use `stop`, and `all` covers every event. A condition tests its field with one of six operators: `regex_match`, `contains`, `equals`, `not_contains`, `starts_with` or `ends_with`. These options form the quick reference in writing-hookify-rules, the skill for authoring rules with the hookify plugin in anthropics/claude-plugins-official.